A sales coach wants new reps to learn what the best closers actually say, especially when a buyer pushes back. The guideline template of the Brand Voice plugin, built by Tribe AI for Claude Cowork, has a section for this called "Language That Works". Its entries are ranked by effectiveness from conversation analysis, if available, and fall into three groups. Top Phrases give the context for using each phrase and why it works. Questions That Engage give the typical outcome each question leads to. Objection Handling Patterns take this form:

```
1. **Objection**: "[common objection]"
   **Response pattern**: "[how top performers respond]"
   **Why it works**: [analysis]
```

The template's usage notes say to omit "Language That Works" if transcript data is unavailable, so the coach gets this material only when transcripts are among the analyzed sources.